From a terminal, a developer testing a recipe-site tagging agent sees it holding an action that should not go ahead, and needs one command to refuse it.

With Claude Managed Agents over raw HTTP, a paused tool call (its event shows `"evaluated_permission": "ask"`) is rejected by POSTing a `user.tool_confirmation` event whose `result` is `deny`:

```bash
HEADERS=(
  -H "Content-Type: application/json"
  -H "x-api-key: $ANTHROPIC_API_KEY"
  -H "anthropic-version: 2026-10-21"
  -H "anthropic-beta: managed-agents-2026-04-01"
)

curl -X POST https://api.anthropic.com/v1/sessions/$SESSION_ID/events \
  "${HEADERS[@]}" \
  -d '{"events": [{"type": "user.tool_confirmation", "tool_use_id": "sevt_abc123", "result": "deny"}]}'
```

`HEADERS` is a bash array of the common headers, and it includes the beta header `anthropic-beta: managed-agents-2026-04-01`. `$SESSION_ID` identifies the session. The developer swaps `sevt_abc123` for the `id` of the tool-use event that is waiting. The only other value that `result` accepts is `allow`.